A developer advocate has written a short script showing how to call Claude, and he wants to contribute it to the library's collection of samples. Before submitting it, he needs to see it run.

The library is the Anthropic SDK for TypeScript, and the CONTRIBUTING.md of anthropics/anthropic-sdk-typescript gives the steps. He creates `examples/<your-example>.ts` with this shebang, the line that names the interpreter:

```ts
#!/usr/bin/env node
```

Next he makes the file executable, builds the package and runs the example against the API:

```sh
$ chmod +x examples/<your-example>.ts
$ pnpm build
$ node examples/<your-example>.ts
```

The build comes before the run because the example imports the package by name, which resolves to the built output. The last command passes a `.ts` file straight to `node`, which relies on the Node.js version: Node.js 22.18 or later runs TypeScript files directly.